Dele works second-line support at a university. A researcher reports that the department's new Claude Desktop settings never arrived, and she can't remember whether a window asked her anything. Dele's usual approach is to request screenshots and guess.

The Claude Desktop log gives him a direct answer. The department uses a bootstrap server, an HTTPS endpoint that returns each user's configuration. Some values it delivers, such as `inferenceCredentialHelper` or an inference base URL, can require the user's approval, and none of the response takes effect while the **Apply settings from your organization?** dialog waits.

The desktop log names the keys that are awaiting consent, and it records the user's decision. By reading it, Dele can see which delivered key held the response back and what the researcher chose. If approval is still outstanding, she opens the app again and clicks **Allow** to apply the response.